Every time a user complains that an interactive panel from a connected tool won't load, network operator Omar finds a new blocked hostname ending in `claudemcpcontent.com` and adds it by hand. The next panel fails under a different name.

Those panels are MCP Apps widgets in Claude Desktop on third-party (3P). Each widget loads in a sandboxed iframe on its own generated subdomain of `claudemcpcontent.com`, so adding names one at a time covers only the widgets already seen. Omar should allowlist the wildcard `*.claudemcpcontent.com` on the perimeter firewall instead.

He also allows `assets.claude.ai`, which serves the fonts that the widget iframes load. Both entries are non-essential service hosts, needed while `disableNonessentialServices` is `false`. The traffic is HTTPS on port 443, and hostname rules are enough, without path-level rules.